Jun, an organization owner at a city water utility using Claude for government, wants to define a separate set of models and spending limits for field supervisors. He looks through the organization admin portal and finds no button for adding one.

He is trying to create a self-managed seat tier, a bundle of allowed Claude models and spend limits that an organization defines itself. The steps are to go to **People > Tiers**, click **New seat tier**, and fill in the form. An organization can create, edit, and delete self-managed tiers only if its tenant has allowed organizations to manage their own seat tiers. Since the button is missing, Jun should ask a tenant administrator to turn on that setting. If the administrator finds that it is already on, the next step is to contact the organization's Anthropic representative.